A curriculum developer keeps her quality checklist for lesson plans as a long markdown file. She wonders whether she must convert it to some structured format before an agent's work can be graded against it.

No conversion is needed in the Claude API's beta Managed Agents. In Create Deployment (`POST /v1/deployments`), a `user.define_outcome` initial event has a `rubric`, the description of how to grade the outcome. Inline, it uses `type: "text"` with `content` in plain text or markdown, which the grader treats as freeform text. The limit is 262144 characters.

```json
{"rubric": {"type": "text", "content": "- States a learning goal\n- Fits in 45 minutes"}}
```

She can also upload the checklist through the Files API and refer to it by ID with `type: "file"`:

```json
{"rubric": {"type": "file", "file_id": "YOUR_RUBRIC_FILE_ID"}}
```